To receive Claude's reply as a series of events in Python, a developer keeps the usual `client.messages.create` call from the Claude Python SDK and then iterates over whatever it returns. The code below prints every event as it comes in, given a `client`, a `model` name and a `messages` list that are already defined.

```python
stream = client.messages.create(
    model=model,
    max_tokens=1000,
    messages=messages,
    stream=True
)

for event in stream:
    print(event)
```

The only addition needed in the request is the argument `stream=True`.